nCino Mortgage LO MCP is built on the open Model Context Protocol (MCP), according to its listing in the Claude marketplace. The listing adds that the plugin, which lets loan officers manage an nCino mortgage pipeline from Claude, connects with no custom integration code. For security it names two mechanisms, saying that the plugin is secured with OAuth 2.0 and PKCE.